**How to get JSON from Claude Sonnet 4.6 while keeping its reasoning**

Suppose a scheduling service needs the Claude API to solve a shift-assignment puzzle and return the result as JSON. The puzzle benefits from thinking, the reasoning Claude does in `thinking` blocks.

1. **Turn thinking on.** Claude Sonnet 4.6 leaves it off when the field is missing.

```json
{
  "model": "claude-sonnet-4-6",
  "max_tokens": 12000,
  "thinking": {"type": "adaptive"}
}
```

2. **Request the structure with `output_config.format`.** The field is compatible with thinking. Because the text block then contains the JSON and nothing else, the thinking block is the place where Claude works the puzzle out.

3. **Don't start the JSON yourself.** Ending the conversation with an `assistant` message such as `{` is called prefill. Claude 4.6 and later models, including Sonnet 4.6, and Claude Mythos Preview reject it. Moving to an older model doesn't rescue the idea: on Claude Opus 4.5 or Claude Haiku 4.5 the API serves the prefilled request but with thinking off, which removes the reasoning the puzzle needed.

4. **Know what `stop_sequences` can cut.** They match only outside thinking. A sequence that turns up in Claude's reasoning won't end the response, so it can't serve as a way to shorten thinking.

5. **Tune depth through effort.** `output_config.effort` sets how much work goes into the response as a whole, whereas `thinking` sets whether thinking blocks are used. If schedules come back shallow, raise effort and then steer thinking from the prompt. If they come back too slowly or cost too much, lower effort, which scales down thinking together with the rest.